The math-olympiad skill caps computation in deep mode, its unlimited-time fallback agent, with a 60-second limit. Its reasoning is that a computation running longer than 60 seconds is probably unbounded, so the agent should kill it and continue symbolically. Small-case enumeration has its own bound of n≤10. These limits apply even though deep mode itself has no wall-clock pressure on the overall solving effort.